Budgets, targeting and audiences on Spotify Ads can be managed from Claude, and reports can be pulled there too, according to a plugin listing in the Claude marketplace. Under the terms that listing describes, no change proceeds before the user has approved it. The tool credited with these tasks is Markifact's Spotify Ads MCP, and the plugin appears in the marketplace under the name Spotify Ads by Markifact.